Sixty days remain on the signing root that a flower-delivery service hopes to reuse for Claude's access to its courier-dispatch tools. The root is still valid, its key is ECDSA, and a password protects the key.

With the **Your own CA** certificate option for an MCP tunnel in Claude Enterprise, this certificate authority (CA) falls short twice. The option adds two requirements to the general CA rules. More than 90 days of validity must remain, so being unexpired is insufficient and 60 days is too few. The key must be ECDSA only and carry no passphrase, so the algorithm passes but the password does not.

The developer creates a fresh private, self-signed root with an ECDSA P-384 key, leaves the key without a passphrase, and gives it a validity period that leaves over 90 days. Both rules are specific to **Your own CA**.